You've confirmed that a worker, the process that executes tools like `bash`, is polling the environment of your self-hosted Claude Managed Agents session, and the session is still stuck. A missing worker isn't the only thing that stalls a session. If the session uses memory stores, find out whether they mounted, because a memory store mount failure also leaves a session stalled.